**Can Claude Desktop get its bootstrap request headers from a script instead of a fixed value?**

*Our token for the config endpoint changes regularly, so hardcoding it in `bootstrapHeaders` won't work. Any options?*

Use `bootstrapHeadersHelper`, a string key available since Claude Desktop 1.32885.1. A bootstrap server is the HTTPS endpoint you host to return each user's configuration, and this key holds the absolute path to an executable that prints the request headers for it as a JSON object:

```json
{"Authorization": "Bearer …"}
```

Claude Desktop launches the helper without arguments and keeps using its output for a few minutes. The result is merged over the static `bootstrapHeaders`, so when both define the same header, the helper's value is sent. Set the key in an MDM profile or the local configuration file.